Claude Mythos 5 does not appear among the supported models for the browser use tool on Amazon Bedrock (bedrock-runtime). The browser use tool, declared as `browser_toolset_20260801` in a Messages API request, lets Claude read and act on webpages in a browser your application controls. Two other Mythos versions, Claude Mythos 5.2 and Claude Mythos 5.1, are listed for it on bedrock-runtime, so support there depends on the exact version.